`computer_toolset_20260801` is the type identifier for Claude's computer use tool, an Anthropic-defined client toolset. A toolset is a group of individual tools, called member tools, enabled by one declaration. Placing this single entry in the `tools` array of a Messages API request gives Claude 17 member tools, among them `screenshot`, `left_click`, `type`, and `zoom`:

```json
{"type": "computer_toolset_20260801"}
```